LinkedIn Ads Skills by PaidSync.ai, a plugin in the Claude marketplace, can get its data in two ways. Its skills can work from exports that the user takes out of LinkedIn Campaign Manager, or they can work live through the PaidSync connector bundled with the plugin. The listing states that the skills ask for the user's approval before any change.